A backend developer's Model Context Protocol (MCP) server runs a long import, and when the upstream API cuts it off, users learn only that something stopped. He has been pasting reasons from logs into support chats. SEP-1686 (Tasks, created 2025-10-20) gives that explanation a place in the protocol. When the underlying request fails during execution, the task tracking it moves to `failed` status, and the `tasks/get` response SHOULD include an `error` string describing the failure. It arrives as an ordinary JSON-RPC `result`, not as a JSON-RPC error:

```json
{
  "jsonrpc": "2.0",
  "id": 4,
  "result": {
    "taskId": "786512e2-9e0d-44bd-8f29-789f320fe840",
    "status": "failed",
    "keepAlive": 30000,
    "error": "Tool execution failed: API rate limit exceeded"
  }
}
```

This shape comes from the experimental tasks feature in the `2025-11-25` specification, which SEP-1686 preserves as a historical record.